**Review comments on a pull request that swaps a sandbox key**

*Pull request description:* "Our summarizer script runs in a Claude Managed Agents cloud sandbox with `limited` networking (beta, header `managed-agents-2026-04-01`). It calls the Messages API with a key from the research team's Claude organization, while the product organization runs the session. To avoid network policy errors, this change gives the script a key from the product organization."

*Comment 1, diagnosis.* The risk is real. The research organization counts as "another organization" even though our company owns it, because the term covers any Claude organization other than the one running the session. A different workspace inside the product organization would count as the session's organization. A Messages API call rejected for this reason returns a 403 with this message:

```text
Access restricted by network policy. Contact IT Administrator.
```

Restricted calls in general return a 400, 403, or 404.

*Comment 2, blocking.* Please drop the swap. Another organization's key must not be replaced with an API key or access token from the session's organization. The fix is to move the call out of the sandbox.

*Comment 3, fallback.* If the call can't be moved, check whether we can trust the research organization. Access tokens and API keys from trusted organizations don't count as another organization's. The exception is a call that triggers a Claude Code routine, so confirm that the script has none of those before relying on trust.

*Comment 4, timing.* The script may still pass today. Before December 14, 2026, the Claude API accepts many of the restricted calls, including a Messages API call made with another organization's key. Schedule the move ahead of that date.

*Status:* changes requested.